Counsel at a biotech supplier, Ruth, keeps getting long memos when she types "review this NDA." She needs a yes or a short list. With her playbook and template in the Claude Cowork working folder, this prompt fits:

```
Triage this NDA against our NDA playbook. For each criterion in the playbook, mark whether this paper meets our standard. If everything passes, mark it cleared and route for signature. If anything is off-standard, list only the exceptions with a one-line reason each so counsel reviews just those.
```

"Each criterion in the playbook" makes the team's positions a fixed checklist, so every NDA is screened the same way. The two outcomes give Claude a binary decision, which lets standard paper move without a lawyer touching it. "One-line reason each" keeps the exception list scannable, so Ruth opens the file already knowing which clause to read.